**Q: If I share the bearer token for my Managed Agents MCP server (the TypeScript quickstart) with a teammate, they can only touch sessions they created themselves, correct?**

No. The server's Anthropic credentials can see every agent and every session in the workspace, and with no allowlist the holder of the bearer token gets the same reach through the model that calls the tools. `list_agents` enumerates the agents, and `get_agent` returns their full system prompts and tool configs. `create_session` runs any of them on your bill. Any `session_id` that the caller learns or guesses can be read, messaged, interrupted or archived. The quickstart, in anthropics/claude-quickstarts, offers `ALLOWED_AGENT_IDS`, a list of permitted agents, to narrow that access.